A cell in Tomás's sales-forecast notebook throws an error halfway through his analysis. His routine so far has been three copy-and-paste trips into Claude's chat: the cell's code, then the error text, then the notebook's name.

In the Claude Code VS Code extension, the Add Cell to Chat command replaces those trips. It places three things in the prompt box: the notebook cell, that cell's text output or error, and an @-mention (a reference to a file in the prompt) of the notebook. Tomás can add a line such as "why does this fail?" before sending.

Add Cell to Chat needs version 2.1.331 or later of the extension, and it has no keyboard shortcut. If Tomás runs an older version, he must update the extension to get the command.